Adding up the seconds saved by three separate tweaks, the maker of a voice-controlled cooking timer on the Claude API promises a total to her cofounder. All three were timed on the Claude model in production, and she also plans to switch models.

That promise rests on two assumptions that a measured latency search rejects. First, a stack of changes counts only once that exact configuration has been measured, because changes interact and their effects needn't add up. Second, a change measured on one model is only an estimate on another.

She should switch the changes on together as a combination and run it on the eval for each configuration carried forward, where a configuration is one model, effort and thinking setting. The number she reports is the one measured for that stack on that model.